Interactive coding agents, the synchronous kind in which a user takes many turns, tend to draw more tokens from Claude Opus 4.8 than autonomous, asynchronous agents that receive a single user turn. The primary cause is that Claude Opus 4.8 reasons more after user turns. The spending can buy something: over a long interactive session, the added reasoning can strengthen long-horizon coherence, instruction following, and coding capability. A team running both kinds of agent on Claude Opus 4.8 can expect the two to differ in behavior as well as in token usage.